**Q: Suppose I start out asking Claude about Zoom preflight diagnostics, but what I really need is an embedded meeting, or some backend plumbing. Where does the Zoom plugin's probe-sdk skill send me?**

The probe-sdk skill has a routing guardrail, a set of rules telling Claude when another skill in the Zoom plugin fits the need. Users who need embedded meeting flows are routed to the meeting-sdk skill. Users who need custom real-time session UX are routed to the video-sdk skill. Backend orchestration of events or APIs is handled by chaining: the guardrail tells Claude to chain with the rivet-sdk, oauth and rest-api skills. The Probe SDK itself is reserved for client-side diagnostics and readiness scoring.